**I assume the DCF command in Anthropic's financial-analysis plugin derives its discount rate with CAPM. Is that correct, and what else goes into the model?**

Yes. In the model-building step of the discounted cash flow (DCF) command in anthropics/financial-services, Claude is told to calculate WACC (weighted average cost of capital) using CAPM (the capital asset pricing model). That is the fourth of six tasks handled with the `dcf-model` skill. Before it, Claude gathers historical financials and market data, builds revenue projections in Bear, Base and Bull cases, and models operating expenses and free cash flow. After it, Claude discounts the cash flows and calculates terminal value, then bridges to equity value and an implied share price.